A one-off Ruby script will rewrite class descriptions for a yoga studio, and its author would rather not depend on whatever the shell happens to export for the AWS region.

The Anthropic Ruby SDK offers both choices through `Anthropic::BedrockClient`, its client for Claude on Amazon Bedrock's `bedrock-runtime` endpoint, available after `require "anthropic"`. Calling `Anthropic::BedrockClient.new` with no arguments uses default credentials, which resolve the region from the `AWS_REGION` environment variable. Passing `aws_region:` states the region in code:

```ruby
require "anthropic"

client = Anthropic::BedrockClient.new(aws_region: "us-west-2")

message = client.messages.create(
  model: "us.anthropic.claude-opus-4-6-v1",
  max_tokens: 256,
  messages: [{role: "user", content: "Hello, world"}]
)
```

This ID routes Claude Opus 4.6 through the US regional endpoint (CRIS), and `us-west-2` is covered by `us.`. The latest SDK defaults to API version `2026-10-21`, which models numbered 4.6 or lower don't support on Bedrock, so the SDK should be pinned to the last major version before that.